Memory, chats, projects, other sessions, and pages a session published as artifacts all survive Claude Tag's inactivity-based cleanup. What can be removed is a Claude Tag session, transcript included, that has been inactive longer than the period the organization chose, even if it is archived or uses a member's personal connectors. The period must be at least 30 days, and some sessions are kept beyond it. Enterprise plan organizations control this with **Retention period for Claude Tag sessions**.